**Q: I only touched `snake.py`. My understanding is that the Cardputer Buddy tooling can send just that file to the device. True?**

True. The dev loop tooling in `buddy/scripts/` of the `build-with-claude` clone includes `push.py`, which pushes a subset of files to the Cardputer-Adv over USB-serial. The cardputer-buddy skill in Anthropic's cwc-makers plugin uses the Snake app as its own example:

```bash
python3 buddy/scripts/push.py --port <PORT> --files apps/snake.py
```

The `--files` option names what to send, here `apps/snake.py`. For `<PORT>`, use the port that `detect.py` reported last run, such as `/dev/cu.usbmodem1101` or `COM3`. Pushing a single changed `.py` file without re-flashing is one of the tasks the skill is meant for, on a device already provisioned by the m5-onboard skill.